**I'd rather my Claude Managed Agents workflow runs stick to agents I wrote and never improvise new ones. Is that enforceable in config?**

It is, through `workflows.inline_agents` in the `multiagent_20261001` block (Claude Managed Agents beta, not accepted on Amazon Bedrock). The default, `{"type": "enabled"}`, lets a workflow, the multi-agent program your agent writes, define its own agents. Disabling it stops that:

```text
workflows: {
  "type": "enabled",
  "inline_agents": {"type": "disabled"},
  "predefined_agents": [...]
}
```

One condition comes with it: `workflows.predefined_agents` must then contain at least one agent, or the request is a 400. Filling the roster doesn't satisfy that, because runs don't use `subagents.predefined_agents`. The list under `workflows` holds up to 20 agents.